Structured outputs on Claude Mythos Preview and on models numbered 5.5 or lower depend on a compile-and-cache step. A developer supplies a JSON schema, the Claude API compiles that schema into a grammar, and the API keeps the compiled result in a cache. Each schema goes through this process. Claude Haiku 5.5 and Claude Fable 5.2 are two of the models that work this way. Strict tool use, which means setting `strict: true` on a tool, runs through the same grammar pipeline.